A freelance developer, Tobias, builds internal tooling for three clients and wants one script that inventories each client's Claude Plugins. The first client has a Claude Enterprise organization, the second has only a Claude Platform (Claude Console) organization, and the third is on Claude Enterprise with HIPAA readiness already enabled.

His script would call List Plugins, `GET /v1/organizations/plugins`, which is part of the Plugins API. That API is available to Claude Enterprise organizations only. It is not available to Claude Platform (Claude Console) organizations, and it is not available to organizations with HIPAA readiness enabled. Tobias can therefore run the inventory for the first client, given a suitable key such as an Admin API key with the `read:plugins` scope. The second client is ruled out by its organization type, and the third by its HIPAA readiness setting.